# How to prepare a clone of the Claude Agent SDK for Python and build a first wheel

These steps are for people contributing to the anthropics/claude-agent-sdk-python repository, the home of the `claude-agent-sdk` package.

**1. Install the git hooks.** A git hook is a script that git runs automatically at a set moment. Run the initial setup script:

```bash
./scripts/initial-setup.sh
```

Your clone now has a pre-push hook. Before a push goes out, the hook runs lint checks, and those checks match the project's CI (continuous integration) workflow.

**2. Know how to bypass the hook.** When you need to push without the lint checks for the moment, add one flag:

```bash
git push --no-verify
```

This is a temporary skip.

**3. Install the build dependencies.** A local build needs two Python packages, `build` and `twine`:

```bash
pip install build twine
```

**4. Build.** A wheel is Python's built package format, and this project's wheel carries the Claude Code CLI inside it. One command produces it:

```bash
python scripts/build_wheel.py
```

The script works through four stages in order. It downloads the Claude Code CLI for the platform you are on, places that CLI in the wheel, builds the wheel along with a source distribution, and finally checks the package with twine.

**5. Look up further options.** To see everything the build script accepts, ask it:

```bash
python scripts/build_wheel.py --help
```